Staff at a dental group have asked their IT administrator to approve a tool that masks patient details in text. She has three questions about any such tool: where the text is processed, whether it is sent anywhere, and whether a copy is kept.

For Redacta, a plugin on the Claude marketplace that replaces patient identifiers and personal data with labelled tokens, the listing answers all three in one sentence: "All processing happens locally in the server process — it makes no network calls and stores nothing." The listing's summary line makes the same claim in shorter form: "on-device, nothing leaves your machine." These are the listing's own statements about Redacta's processing. On its account, the work is done locally, the plugin contacts nothing over the network, and it retains none of the text it handles.